Provisioning for an invoicing tool lives in a Python script, and the developer hopes it can define every kind of automated access to Claude: permission to run inference, developer access to a workspace, tunnel management, and organization-wide administration.

Only part of that list can be scripted. In Claude Platform's Workload Identity Federation (WIF), each grant is a federation rule, which binds an issuer to a service account and has an `oauth_scope`. OAuth-authenticated callers of the Admin API endpoints can only create or modify rules whose `oauth_scope` is `workspace:developer` or `workspace:inference`. Rules with any other scope, such as `org:admin` or `workspace:manage_tunnels`, must be created or modified in the Claude Console.

So the script calls `client.organization.federation.rules.create()` for the developer and inference rules, and someone sets up the other two in the Console. Switching to an Admin API key is no way around this, because these endpoints do not accept one.